**Q: I've only ever used Claude in the chat window and I've never built anything with an LLM. Is there a beginner course for developers, or will I be lost?**

Take Claude Platform 101 on Claude Academy. It runs about 1.5 hours, includes one quiz, and teaches developers to build on the Claude Platform from the ground up. It is meant for people who have only chatted with Claude as well as those who have made a few API calls. No experience with agents or with building on LLMs is required, and each lesson builds on the one before it. You do need to be comfortable reading and writing code in at least one language and have basic command-line familiarity, enough to follow along and run a script.